**The budget `amount` in the daily-brief `deployment.md`**

`deployment.md` in the daily-brief quickstart (Claude Managed Agents, anthropics/claude-quickstarts) caps each run at $5.00. The amount is a string in cents:

```yaml
amount: "500"
```

The README suggests tightening the cap after a week of real runs. A run that reaches the budget pauses rather than fails, and from the Slack channel that looks like silence. If a brief goes missing, check the deployment's runs in the Console.